**Users sign in to Google fine, but the Drive and Gmail servers still turn Claude away. Surely a successful sign-in means the OAuth client is configured right?**

A completed sign-in doesn't prove that. With Claude Desktop on third-party inference, Google's Workspace MCP servers (Gmail, Drive, Calendar, Docs, Sheets, Slides and Chat) refuse Claude's requests, even for a signed-in user, unless one option is selected on the OAuth client.

In the Google Cloud console, go to **Google Auth Platform > Clients**, open the client that your server entries use, and select **Use this client for an AI-powered agent**. The requirement covers older clients too, so verify the option on one you created earlier, such as the client you first made for BigQuery.